**The Claude Code plugin for JetBrains IDEs**

The Claude Code JetBrains plugin is the dedicated integration between Claude Code and JetBrains development environments. It works with most JetBrains IDEs, including IntelliJ IDEA, PyCharm, Android Studio, WebStorm, PhpStorm and GoLand. Its features include interactive diff viewing, where code changes appear in the IDE's diff viewer, and selection context sharing, where the text or tab that a developer has selected reaches Claude Code automatically. The plugin depends on a separately installed Claude Code CLI.